`pending.done()` and `pending.result()` collect the summary in a Python background compaction loop (beta, Claude API), where `pending` is the `Future` of the compaction request. Each turn begins with a check, and a finished summary is swapped in before that turn's request is sent:

```python
if pending is not None and pending.done():
    swap_in(history, pending.result(), sent)
    pending = None
```

After the loop, the program waits for a request that is still running, so the summary is not lost before saving or continuing the conversation:

```python
if pending is not None:
    swap_in(history, pending.result(), sent)
```

`swap_in` replaces the first `sent` messages with the summary.